**Zoom Meeting SDK Web Client View: I create a client instance and await promises on it, correct?**

No. Client View, the full-page Zoom meeting interface in the Zoom Meeting SDK for Web, runs through one global singleton named `ZoomMtg`, and its API style is callback-based. You pass `success` and `error` functions in the options object of calls such as `ZoomMtg.init()`:

```javascript
ZoomMtg.init({
  leaveUrl: '/meeting-ended',
  success: () => console.log('SDK initialized'),
  error: (err) => console.error('Init failed:', err)
});
```

The payload for `ZoomMtg.join()` takes the same pair of callbacks. Events in Client View are handled with `inMeetingServiceListener()`. The Client View skill in the partner-built Zoom plugin (anthropics/knowledge-work-plugins) lists these as the API object, API style and event mechanism.